Spotify made something like 4,500 production deployments every day, according to Niklas Gustavsson, the company's Chief Architect and VP of Engineering, in his Office Hours interview with Anthropic's Boris Cherny. Gustavsson noted that this volume means many opportunities for things to go wrong. He concluded that Spotify needs good practices for making sure that everything shipped into production has the quality the company wants.